**Automating tool permission decisions in Claude Code**

Requests for permission to use a tool can be approved or denied automatically in Claude Code, according to custom logic that the user supplies. Since version 2.0.54 that logic can also handle "always allow" suggestions and apply updates to permissions. The mechanism behind this is a hook, first shipped in version 2.0.45, whose name is `PermissionRequest`.